A draughtsperson at a small architecture practice spends part of each afternoon with a browser tab open on Autodesk's help site, copying passages into a chat with Claude so that it can explain them. She wonders whether Claude could reach those help pages without her acting as the courier.

The Claude marketplace on claude.com lists a plugin for this purpose, called Autodesk Product Help. Its tagline is "Securely access Autodesk's help documentation". The plugin is built on the Autodesk Product Help MCP Server, which is the component that links an AI agent to Autodesk's official product documentation. To get it, she opens the page at claude.com/marketplace/plugins/autodesk-product-help and selects the "Add to Claude" link, which opens in a new tab.